An organization that isn't enabled for changes, or that has a restricted compliance configuration, receives an access error from the beta Claude Tag API. An organization without the API at all sees `404` on every request. The API refuses these requests before it checks them against a rate-limit budget, so the responses omit `anthropic-ratelimit-requests-limit`, `anthropic-ratelimit-requests-remaining`, and `anthropic-ratelimit-requests-reset`. Only Claude Enterprise organizations can use the Claude Tag API.